Twenty-four tools make up one plugin's tool list in the Claude marketplace on claude.com. Seven have names beginning with `edit_`: `edit_board`, `edit_doc`, `edit_mindmap`, `edit_sequence_diagram`, `edit_flowchart`, `edit_wireframe` and `edit_comment`. Four begin with `get_`: `get_resources`, `get_comments`, `get_history` and `get_user_view`. Five end in `_resource`: `create_resource`, `copy_resource`, `move_resource`, `update_resource` and `delete_resource`. The other eight are `search`, `fetch`, `how_to`, `add_board_content`, `layout_flowchart`, `arrange_objects`, `send_feedback` and `upload_attachments`. Together they are the tools of the Whimsical plugin for Claude.